**I just want to tack a few extra instructions onto Claude Code when I launch it, without losing any of the built-in ones. Is a custom output style the way?**

There's a closer fit: the `--append-system-prompt` flag. You pass it when you start Claude Code, and it adds your text to the system prompt while removing nothing.

A custom output style, the Markdown file that sets Claude's role, tone, and response format for a session, can take something away. Under Claude Code's full system prompt, a custom style omits the built-in software engineering instructions unless its `keep-coding-instructions` frontmatter field is `true`. So for a pure addition supplied at startup, reach for `--append-system-prompt`, and use an output style when you want every response in a particular voice, length, or format, or Claude in another role.